**Does picking an older Claude model get me a stable version of message threads?**

*We run `claude-opus-4-8` in production. My thinking is that threads are only experimental on the newest releases and have settled down on models that have been around longer. Right?*

No. The age of the model makes no difference. Message threads, the Messages API feature that keeps a conversation on the server for a short time so that each later request carries only the new messages, are in beta on every model that supports them. That covers `claude-opus-4-8`, `claude-sonnet-4-6` and `claude-haiku-4-5-20251001` as much as `claude-opus-5-6` or `claude-fable-5-2`. Whichever supported model you choose, the request needs the beta header `message-threads-2026-08-12` along with the `thread` parameter.